**`ce-project-tags-2026-10-09`: required on every call**

This string is the beta header for project tags, a beta feature managed through the Claude Admin API. It belongs on every request, not only the first one. Leaving it off can make every request return `404`. The header alone isn't enough, though: an organization that doesn't have access to project tags can see the same blanket `404`, as can a request that uses an Admin API key for a parent organization.